A name, a model, a system prompt and tools make up a basic agent definition in Claude Managed Agents (beta). Java code sets each of them on `AgentCreateParams.builder()` and submits the result with `client.beta().agents().create(...)`. The model ID, for example `claude-opus-5-6`, is passed through `BetaManagedAgentsModel.of(...)` on its way into `.model(...)`. In this snippet, `toolset` is a `BetaManagedAgentsAgentToolset20260401Params` object built beforehand.

```java
var params = AgentCreateParams.builder()
    .name("Coding Assistant")
    .model(BetaManagedAgentsModel.of("claude-opus-5-6"))
    .system("You are a helpful coding assistant.")
    .addTool(toolset)
    .build();
var agent = client.beta().agents().create(params);
```